**Order of operations for an activity timeline**

The team behind a weather-alert app, built on the Claude API, wants an internal page that lists activity in their Claude Console organization. A developer intends to use an admin key that was created months ago, and to ask for the relevant feature to be switched on next week.

The feature is the Compliance API, which reads records for audits, and the timing matters. In a Claude Console organization, a Console Admin API key created after the Compliance API is turned on can read activity records, known as the Activity Feed, through it. The months-old key does not meet that condition.

The sequence is: first get the Compliance API turned on, then have an admin create a new Console Admin API key (only admins create them), then use that key to query the Activity Feed.